**Keeping a model choice after restarting Claude Code**

A developer working in a project that pins one model may prefer another and want that preference to last. From April 22, 2026, Claude Code 2.1.117 kept the chosen model through restarts despite the project's different pin. To make the origin visible, the startup header began indicating when a project or managed-settings pin supplied the active model. The command whose selections gained this persistence was `/model`.